**bubblewrap and socat for Claude Code on Linux and WSL2**

bubblewrap and socat are two programs that the Linux sandbox in Claude Code uses. Bash sandboxing, which limits where Claude's shell commands can write and connect, needs both of them on Linux and on WSL2. On Debian or Ubuntu, this command installs the pair:

```bash
sudo apt-get install bubblewrap socat
```

Restart Claude Code once the installation finishes. Ubuntu has one known obstacle: AppArmor can stop bubblewrap from starting.